**`options` on a Claude Code plugin `userConfig` field**

In a Claude Code plugin manifest (`plugin.json`), `userConfig` declares the values Claude Code prompts the user for when the plugin is enabled. Adding `options` to one of those fields makes the user choose its value from a fixed list. This `tone` field accepts three values and defaults to the first:

```json
{
  "userConfig": {
    "tone": {
      "type": "string",
      "title": "Tone",
      "description": "Voice for generated replies",
      "options": ["neutral", "warm", "formal"],
      "default": "neutral"
    }
  }
}
```

The key has a compatibility cost: once any field declares `options`, users on Claude Code versions before v2.1.271 can't load the plugin.